**Q: Once I've located a case through Descrybe, what can Claude actually pull back for me? I assume I can get the PDF and not just a summary.**

That assumption is correct. The Descrybe Connector, offered through the Descrybe Legal Engine plugin in the Claude marketplace, can retrieve case summaries, case PDFs and focused opinion passages. Four of its listed tools have names that begin with `get_case`: `get_case_summary`, `get_case_pdf`, `get_case_passages` and `get_case_details`. This gives you a choice among a summary of the case, the case as a PDF, or selected passages from the opinion when you are working with U.S. primary law in Claude.